**The order-lookup prompt edit on tau2-bench retail**

The order-lookup edit, step 3 of Anthropic's first tau2-bench retail search with the Claude API skill's `hillclimb` command (September 6, 2026), told Claude Sonnet 5 at `low` effort to look up the customer's orders after login instead of asking for an order ID. It saved no money, because the turn it freed became another lookup turn. Its score did not hold either: 79.8% on the two selection runs, then 74.3% on three fresh runs. The search left the edit in place as cost-neutral.